**Exactly which bytes to verify in a transparency log checkpoint**

Trimming whitespace or discarding unknown lines before a signature check changes the signed message of a checkpoint in the Compliance API's beta Access Transparency transparency log. The final newline ahead of the blank line is signed. So is any additional line that appears after the root hash, even though a verifier should disregard the meaning of lines it does not understand. The input to verification is therefore all bytes before the blank line, left intact. That span is called the note body.